**Two documents that keep getting pasted into chat**

Kwame, a solo developer running a booking site, has two text files open all day. One describes how his API endpoints should be written. The other lists the steps for shipping a release. He copies them into Claude Code whenever they come up.

Both files can become skills, which are markdown files that add capabilities to Claude's toolkit in Claude Code. A skill can be reference material, which matches his API style guide, or an invocable workflow triggered with `/<name>`, which matches his release steps. With a skill named `deploy`, he would type:

```
/deploy
```

Kwame can create his own skills like these, and some come with the product. Claude Code includes bundled skills such as `/code-review`, `/batch`, and `/debug`.